# How to add Claude Tag to a Slack channel and confirm that it works

Claude Tag puts Claude in your team's Slack workspace as a member. This procedure adds Claude to one channel and tests it, and it takes about five minutes.

1. **Pick a channel that you already work in.** The test depends on earlier posts, so the channel needs some recent work in it.
2. **Invite Claude.** Type this command in the channel's message box:

   ```
   /invite @Claude
   ```

3. **Tag Claude with a short question about the channel's recent work.** Any brief question will do, such as asking what the team discussed most recently.
4. **Check the result against two conditions.** Claude must have replied in the channel, and its answer must draw on something that was already posted there. The setup is done when both are true.
5. **If no reply comes, ask for Claude to be turned on.** Go to whoever manages Claude Tag for the channel, ask that person to turn Claude on for it, and then try again.

## Continuing the conversation

Once Claude has answered, you can keep going in the same thread. Write a reply there to add context or to change course. A new tag is unnecessary, because Claude reads every reply in that thread. If your first question was too broad, for example, reply in the thread with the narrower question that you meant to ask.